A school district's Microsoft Entra Global Administrator, Rosa, has added the two Claude apps to her tenant through Microsoft Graph Explorer, yet teachers still can't connect their school accounts. In the manual setup of the Microsoft 365 connector for Claude, admin consent is the next step, and it is granted once per app.

Rosa replaces `{your-tenant-id}` with her organization's tenant ID and visits each URL in a browser.

M365 MCP Client for Claude:

```
https://login.microsoftonline.com/{your-tenant-id}/adminconsent?client_id=08ad6f98-a4f8-4635-bb8d-f1a3044760f0
```

M365 MCP Server for Claude:

```
https://login.microsoftonline.com/{your-tenant-id}/adminconsent?client_id=07c030f6-5743-41b7-ba00-0a6e85f37c17
```

Each URL prompts her to consent, on behalf of the organization, to the delegated permissions that the integration requires. After both are accepted, people on Free, Pro, Max, and Ultra plans can connect from Customize > Connectors. On Team and Enterprise plans, a Claude organization Owner must enable the connector first.